Getting a cloud environment ID for Claude Managed Agents (beta) in Rust takes a name, a cloud configuration with network settings, and one awaited call. Here the name is `my-dev-env`:

```rust
let network = BetaLimitedNetworkParams::new();
let params = EnvironmentCreateParams::new("my-dev-env")
    .config(BetaCloudConfigParams::new().networking(network));
let environment_id = client.beta().environments().create(params).await?.id;
```

The Anthropic Rust SDK method doing the work is `client.beta().environments().create`. All three types involved, `EnvironmentCreateParams`, `BetaCloudConfigParams` and `BetaLimitedNetworkParams`, are imported from `anthropic::types::beta::environments`.